**Capital letters didn't get the agent's attention**

A catering company's agent on Claude Opus 5.6 checks supplier prices with tools while it drafts event quotes. When a quote nears the client's budget, the application inserts a system message directly after the tool results, telling the agent to suggest cheaper dishes. The agent often carries on as if the message weren't there. The developer tried rewriting it in capital letters, without improvement.

Placement is the relevant detail. Claude Opus 5.6 may ignore a system message that follows tool results. The recommended fix on the Claude API is to open that system message with an introductory line, so that the instruction isn't the first thing in it. The developer restores normal capitalization, adds an introductory line above the budget instruction, and reruns a few past quotes to see whether the cheaper dishes now appear.